In the `cease-desist` skill of the ip-legal plugin (part of Anthropic's claude-for-legal repository), the draft structure for a cease-and-desist letter gives rules for the Re: line and the opening. The Re: line is concise and does not reveal privileged strategy. The skill supplies this template:

```
Re: Unauthorized use of [MARK] (US Reg. No. [•])
```

The opening that follows it identifies four things: the sender, the right being asserted, the registration if there is one, and the fact of the letter.